The lesson reflection in "Welcome to AI Fluency for Creative Work," the first lesson of the Claude Academy course "AI Fluency for Creative Work," poses one question to learners: "Where did your current stance on AI come from: analysis, experience, or the surrounding discourse?" It directs a creator's attention to the origin of the view they hold now, in a course where decisions about AI use are meant to result from analysis.